Someone who wants to get legal queries answered, search vaults, or carry out research from inside Claude can find an integration for that in the Claude marketplace. Its name is Harvey. According to the marketplace listing, adding it brings Harvey's legal intelligence into Claude, and the tagline on the page reads "Answer legal queries, search vaults, and research".